Choosing a CSV header for a nested ASM JSON quantity such as `viable-cell-density` takes two steps. The hyphenated name is rewritten with underscores as `viable_cell_density`, and then a suffix says which part of the quantity the column holds: `_unit` for `.unit`, and `_value` for `.value`, though `_value` may be left off when it is obvious. That yields headers like `viable_cell_density` and `viable_cell_density_unit`. The rule, snake_case with descriptive suffixes, is set out in the flattening guide of Anthropic's instrument-data-to-allotrope skill in the Bio-Research plugin.